A presentation designer reviewing an automated funding slide notices that some companies have their real logo beside a takeaway while others show only an initial. The S&P Global funding-digest skill, in the anthropics/financial-services repository, expects this. By the skill's own figure, the `simple-icons` npm package provides about 43% coverage for typical deal flow companies. The remainder use an initial-based fallback generated with `sharp`. Claude is told to keep a consistent icon style and not to mix random approaches.

A further fallback covers installation trouble. If `simple-icons` or `sharp` fail to install, the skill uses shape-based initials drawn in pptxgenjs, the library that builds the slide: a gray ellipse with white text overlaid. That method requires no external dependencies.